Ablation with two eval cells answers whether a suspect block in a Claude prompt is load-bearing, meaning that results depend on it. Cell one runs the cleaned opener by itself; cell two runs the cleaned opener with the block added. The test is cheap. Applied to a forced-reasoning ritual in one measured case, it returned costs within 2% of each other and an exact tie on the held quality gate. The ritual was judged dead weight, with the qualification that this holds only at the scale the test could detect.